`redirect_uri` must hold the real port, even when the app registered a wildcard port for signing in with Claude (beta). Desktop and CLI apps of either client type can take the callback on `localhost`, `127.0.0.1`, or `[::1]`. To accept any port, the developer registers an asterisk in the port position:

```
http://localhost:*/callback
```

The asterisk is for registration only. In the request, the app replaces it with the port number that it is actually using.